**Anthropic Java SDK 3.17.0**

Version 3.17.0 of the Anthropic Java SDK, released on 2026-12-03, added two features: the beta analytics list of projects in the new projects experience, and the `organization_url_fetch_disabled` error code. It also improved client performance. Timestamps were parsed without throwing exceptions first, and decoding became faster for streamed events and other unions, including unions with many variants.